**Asked by a backend developer:** Calls to Claude with a Linked billing customer's token work in the morning and fail by lunch. I assumed the token was long-lived, like an API key. Is it?

**Answer:** No. In Claude Platform Linked billing (Claude Platform OAuth, in beta), a customer's OAuth access token is valid for 1 hour at most. Your back end has to renew it before then by sending that customer's refresh token to the token endpoint on `auth.claude.com`. The reply contains two new credentials: an access token and a refresh token. Overwrite your stored refresh token with the new one, because it replaces the token you sent. Switch callers to the new access token promptly as well, since the previous access token stops working within a few minutes of the refresh.